Before her team adopts a plugin, a law firm's knowledge manager likes to read its instructions. She opens the short file for switching off skills and finds a summary and some safety rules, then wonders where the full procedure is written.

In legal-builder-hub, a plugin in Anthropic's claude-for-legal repository, the `disable` skill delegates that detail. The detailed uninstall, disable and re-enable workflows live in a reference skill named `skill-manager`. The `disable` skill's opening instruction is to run the `disable` workflow from `skill-manager` against the named skill, and it tells Claude to load `skill-manager` before doing substantive work.

To review the complete steps, she should read `skill-manager`. She will find all three related workflows there, covering removal of a hub-installed community skill, turning one off, and turning it back on.